**We have a trusted internal agent and a less trusted one. On self-hosted Claude Managed Agents, is giving each its own workspace and environment enough separation?**

It isn't. A separate workspace and environment per trust boundary is the suggestion in the security model for self-hosted sandboxes, where Anthropic runs the service. When you host the service too, each trust level needs its own deployment, meaning its own server or servers, database, and sandboxes. Your two agents therefore belong in two deployments.

That security model otherwise applies to self-hosted Managed Agents, with one more difference. Whatever it assigns to Anthropic becomes your responsibility, and that includes securing the server, hosting memory stores, and detecting unusual usage.